A mail carrier asks the Claude app on her iPhone to compare this month's walking and sleep with last month's. Step counts show up, but sleep is missing from the answer.

Claude for iOS reads this information from Apple Health through its health features, which are in beta. When health data isn't appearing or seems incomplete, she should verify that she has a Pro, Max, or Ultra plan and is located in the US. Next she should check that Claude has been granted access to the relevant data types in Settings > Health > Data Access & Devices > Claude.

Asking about a specific data type helps confirm which categories Claude can access. She tries "Show me my sleep patterns over the past two weeks" as a test. Claude is not a medical device and cannot provide medical guidance.